Omar writes software for a museum's ticketing office. His visitor-data summaries come out as flat lists of totals, and he wants to define an assistant that leads with findings and backs them with figures.

In Claude Managed Agents, Anthropic's hosted agent runtime, the object to define is the agent, which pairs a model with a system prompt and a set of tools. The Python call takes `name`, `model`, `system` and `tools`, plus an optional `metadata` dictionary:

```python
agent = client.beta.agents.create(
    name="visitor-analyst",
    metadata={"team": "ticketing"},
    model="claude-sonnet-5-5",
    system="You are a senior data analyst. Lead with the most actionable finding.",
    tools=[{
        "type": "agent_toolset_20260401",
        "default_config": {"enabled": True,
                           "permission_policy": {"type": "always_allow"}},
    }],
)
```

Omar should spend his effort on `system`. In the Claude Cookbook data analyst example, which uses `claude-sonnet-5-5`, most of the output quality comes from the system prompt, which asks for narrative structure and findings backed by specific figures.